A procurement assistant startup has direct agreements with two new clients. Its developer runs both against Anthropic's list of qualifying companies: the retailer matches and the shipping firm doesn't. Account managers ask what each client should do next.

For Enterprise Frontier Safeguards (EFS) on Claude Platform, the match against the eligibility list has two outcomes for a customer with a direct agreement.

The retailer is on the list, so it is eligible. The startup can mark its user profile, the record representing that customer, and the retailer has nothing to complete with Anthropic.

The shipping firm is absent from the list. Here the startup asks its Anthropic account team. The firm is treated as a customer without EFS unless and until Anthropic approves it.